A contributor who wants to add a review rule for hand-written code in the Anthropic SDK for Java has one place to put it: under the heading "This repository's own rules". Everything outside that heading is generator output, so edits there are made in the generator instead. The file in question is REVIEW.md in anthropics/anthropic-sdk-java, which tells reviewers what to raise as Important alongside functional bugs and what to leave unreported.